The Schema, Section 1.2 in the clinical-trial-protocol skill from Anthropic's anthropics/healthcare repository, is a text-based flow diagram of study progression. Its required elements are the screening period with duration and key activities; randomization with its allocation ratio, such as 1:1, if the study is a randomized controlled trial (RCT); each study arm with its label, target enrollment, intervention details and treatment duration; key time points (Baseline, Week 4, Week 12, End of Treatment, Follow-up visits); the follow-up period with duration and key assessments; and the study end.